Because an agent's `system` field stays fixed for the whole of a Claude Managed Agents session, new operator guidance has to arrive by another route. Say a data-cleanup agent must start reporting dates in ISO format, both now and for the remainder of its work. The application sends that rule as an event, which takes hold in the current turn and persists through all later ones. On the select Claude models that support mid-conversation system messages, that event is `system.message`.